Which credential can open a user-profile message that one of Anthropic's Safety Cases has flagged? On Claude Platform, an access token cannot. In certain organizations, certain keys of another type can read it through the beta Safety Cases API, namely Enterprise Admin API keys. Holding such a key does not guarantee the access, since it extends neither to every key of that type nor to every organization.